A `permissions.allow` rule for MCP tools in Claude Code has one restriction on wildcards. MCP tool rules begin with the prefix `mcp__<server>__`, and `*` can appear only in the tool name that follows it. The server name can't contain `*`. This rule is valid because `github` is spelled out and the wildcard sits in the tool portion:

```json
{
  "permissions": {
    "allow": ["mcp__github__get_*"]
  }
}
```